After six months of use, an AI translator should work like an internal team member who knows the merchant's brand inside out. Anatole Rozan stated this as a goal, and he said what makes it possible is Claude's ability to reason about context and not just words. Rozan co-founded Reversia, the e-commerce translation platform for Shopify that used Claude Sonnet 4.6 as its main translation model when Anthropic's case study was written.